Computer use, which lets Claude click and type in apps in Claude Cowork and Claude Code, should not be given permission to access sensitive apps such as banking, healthcare, or government apps, according to Anthropic's recommendation. Anthropic also strongly advises against using it to manage financial accounts or investments, handle legal documents or contracts, process medical or health information, or interact with apps containing other people's personal information; that list is not exhaustive. The feature is in beta for Pro, Max, and Ultra plans in Claude Desktop on macOS and Windows.